**Network prerequisites for Claude Enterprise MCP tunnels**

*Claude Enterprise MCP tunnel, locked-down network, forward proxy in place. What does our network team need to review?*

Give them three topics: hostnames, ports, and forward proxy settings. Those make up the network requirements for MCP tunnels in Claude Enterprise, and the details are at https://platform.claude.com/docs/en/agents-and-tools/mcp-tunnels/claude-enterprise/network-requirements.

Keep your forward proxy distinct from the tunnel's own proxy, the component that connects to your MCP servers. That component has separate limits worth passing along. It reaches MCP servers over IPv4 only, and it connects only to addresses in an allowed range. For any other address, it logs `IP validation failed`.